**Q: Small image previews started appearing in my Claude Code transcript in kitty. Can I make them bigger, or get rid of them?**

You can do both. Claude Code 2.1.353 (December 18, 2026) added image thumbnails to the fullscreen transcript in the Ghostty and kitty terminals, except on third-party providers. Click a thumbnail to enlarge it. To turn thumbnails off, set this environment variable:

```bash
export CLAUDE_CODE_IMAGE_THUMBNAILS=0
```

Version 2.1.354 (December 21, 2026) added fullscreen thumbnails in iTerm2 3.7.9 and later as well, except in tmux and on third-party providers.